`client.messages()`, the non-beta call path of the Claude API Java SDK, takes its types from `com.anthropic.models.messages.*`. Its sibling `client.beta().messages()` takes them from `com.anthropic.models.beta.messages.*`. The two packages overlap in one name: each defines a `MessageCreateParams`. Only the version from the package tied to the called path is the right import.

```java
// File that calls client.messages()
import com.anthropic.models.messages.MessageCreateParams;
```

```java
// File that calls client.beta().messages()
import com.anthropic.models.beta.messages.MessageCreateParams;
```